**Q: How do I view, change and clear an organization plugin's installation settings in Python? I keep mixing up the arguments.**

The Anthropic Python SDK has three beta methods on `client.beta.organization.plugins.installation_settings`. Two act on one setting, identified by `target`, at /v1/organizations/plugins/{plugin_id}/installation_settings/{target}. These are `update(target, *, plugin_id, **params)`, a POST returning `BetaPluginInstallationSetting`, and `remove(target, *, plugin_id)`, a DELETE returning `BetaDeletedPluginInstallationSetting`. In both, `target` comes first and `plugin_id` is keyword-only. The third, `list(plugin_id, **params)`, takes the plugin ID first, calls GET /v1/organizations/plugins/{plugin_id}/installation_settings and returns `SyncPageCursor[BetaPluginInstallationSetting]`.

```python
settings = client.beta.organization.plugins.installation_settings
current = settings.list(plugin_id)
updated = settings.update(target, plugin_id=plugin_id, **params)
removed = settings.remove(target, plugin_id=plugin_id)
```